Set Plugin Installation Setting in the Claude Plugins API can be called with curl. This request sets an organization-owned Plugin's installation setting to `required`. `$PLUGIN_ID` holds the Plugin's ID, `$TARGET` holds `organization` or an RBAC Group's ID, and `$ANTHROPIC_API_KEY` holds an Admin API key with the `write:plugins` scope. The API is for Claude Enterprise organizations only.

```bash
curl https://api.anthropic.com/v1/organizations/plugins/$PLUGIN_ID/installation_settings/$TARGET \
    -H 'Content-Type: application/json' \
    -H 'anthropic-version: 2026-10-21' \
    -H "Authorization: Bearer $ANTHROPIC_API_KEY" \
    -d '{
          "installation_preference": "required"
        }'
```